# Review comments on a draft OpenTelemetry destination for the Claude API

A teammate posted the values below before entering them in the Claude Console. They describe a destination, the record that gives the Claude API an observability platform's OTLP endpoint and the means to authenticate with it.

```text
Provider:             Custom
OTLP endpoint URL:    https://gateway.example.com/otlp/v1/traces
Request headers:      authorization: Bearer YOUR_OBSERVABILITY_API_KEY
Traces endpoint URL:  https://traces.example.net/custom/traces
```

**Provider.** **Custom** is correct only if our platform isn't in the list, so please check. When a listed platform is selected, the Console collects that platform's details, an API key for example, and the three fields that follow aren't requested.

**OTLP endpoint URL.** Remove `/v1/traces`. This field holds the base URL, and the API adds that suffix. The `/otlp` prefix can stay, which leaves `https://gateway.example.com/otlp`. Using HTTPS and a hostname rather than an IP address is right.

**Request headers.** The key sits in a header value, the only place where credentials belong. The API includes these headers in each request to the endpoint. Keep your own record of the key, because the Console stops showing header values once the destination is saved.

**Traces endpoint URL.** This one can't stay as written: `traces.example.net` differs from `gateway.example.com`, and the two URLs must share a host. The field is optional and overrides the default address when set. Leave it blank if the gateway receives traces at the base URL plus `/v1/traces`. Otherwise enter a full URL on the same host, such as `https://gateway.example.com/custom/traces`.